# Self-test: when does EFS data leave a customer-owned bucket?

Enterprise Frontier Safeguards (EFS) is in beta and can write to a bucket you own on Amazon S3 or Google Cloud Storage. Answer each exercise before reading its solution.

**Exercise 1.** On Claude Platform, one object under `slab/` in an S3 bucket holds some content that is past its retention period and some that isn't. Does Anthropic delete it?

*Solution.* Not yet. Anthropic deletes a `slab/` object only after everything inside it has passed its retention period.

**Exercise 2.** Will every `slab/` object eventually go?

*Solution.* No. Anthropic searches each day's objects for ones to delete during a limited number of days. An object still present when that window closes stays, and the setup files include no lifecycle rule that would delete it.

**Exercise 3.** A write to `media/` in the S3 bucket was interrupted and then repeated. What might be left, and in what state?

*Solution.* Objects that Anthropic no longer tracks. They remain encrypted. A monthly cleanup looks for them but can leave them where they are.

**Exercise 4.** A workspace still uses that S3 bucket. May you delete the untracked objects yourself?

*Solution.* Leave them. If you can't keep them, contact your Anthropic account team.

**Exercise 5.** A second bucket is on Google Cloud Storage. What removes Sealed Safety Data there, and can you shorten the schedule?

*Solution.* The bucket's own lifecycle rules delete each object once it's 28 days old. Those rules shouldn't be changed, so the schedule stays as it is.